Asking for a brief status line during Claude's reasoning leads to a 400 error when the request comes from a HIPAA-enabled organization on Claude Platform. The cause is eligibility: thinking as a whole is HIPAA eligible in the Messages API, while this beta display feature, thinking titles, is not. The part of the request that triggers the error is the following beta header:

```text
thinking-display-titles-2026-12-01
```